The estate-and-tax-brief skill, part of Anthropic's Claude for Financial Advisors plugin, prepares a meeting-ready brief that checks whether a household's accounts are set up the way its estate plan intends. It sorts the mismatches that it finds into three priority tiers: High, Medium and Low. The resulting list of flags is ranked so that the advisor sees the highest-consequence items first, and the skill describes that prioritized list as the point of the brief.